Work done before a refusal need not be thrown away. A retry on the Claude Messages API can end its `messages` with one assistant message holding the refused `content`, so that the fallback model (such as `claude-opus-4-8` after `claude-opus-5-5`) carries on from the partial text and completed server tools don't execute twice. The retry also sends the fallback credit token and the `fallback-credit-2026-07-01` beta. This option is open when the refusal's `stop_details` shows `true` for `fallback_has_prefill_claim`.